What does the tool runner do without being told? This beta helper in Anthropic's client SDKs automates four things during tool use with Claude:

- It runs a tool when Claude calls that tool.
- It handles the request/response cycle.
- It manages the state of the conversation.
- It provides type safety and validation.

The developer's part is to define the tools with the SDK helpers and then use the runner to run them.